**How to Prepare a Zoom Virtual Agent Web Integration with the Zoom Plugin's Reference Map**

These steps draw on the Web Reference Map in the virtual-agent skill of the partner-built Zoom plugin for Claude, published in the GitHub repository `anthropics/knowledge-work-plugins`. The map lists links and notes without fixing an order; the sequence below is one way to work through them.

1. **Choose between campaign mode and Entry ID mode.** According to the map, campaign mode gives administrators central routing and keeps app-code churn lower, meaning fewer changes to the application's code. Entry ID mode is the one to apply selectively, because the plugin warns that it can add friction.

2. **Open the Zoom page that matches the job.** The map points to four core documents. A developer new to the product would begin at https://developers.zoom.us/docs/virtual-agent/web/get-started/. Embedding the chat is covered at https://developers.zoom.us/docs/virtual-agent/web/chat/, and campaign controls are at https://developers.zoom.us/docs/virtual-agent/web/campaigns/. The SDK reference lives at https://developers.zoom.us/docs/virtual-agent/web/reference/.

3. **Put three items on the preflight list.** The plugin's instruction reads: "Keep script host, CSP, and environment alignment (`us01`/`eu01`) in preflight checks." The first item is the script host, the second is the CSP, short for Content Security Policy, and the third is alignment of the environment, for which the map gives the identifiers `us01` and `eu01`.

A team that settles on campaign mode in step 1, for example, would consult the `campaigns` page in step 2 and then check script host, CSP and `us01`/`eu01` alignment in step 3.